`client.Beta.Agents.New`, the Go SDK's beta call for creating a Claude Managed Agents agent, is not given any MCP secret. For a server that requires authentication, the call records only what the server is called and where it lives. The credentials for that URL are stored in a vault, an object that holds credentials for MCP server URLs, and the vault is attached later, when a session is created.

```go
agent, err := client.Beta.Agents.New(ctx, anthropic.BetaAgentNewParams{
    Name:  "GitHub Assistant",
    Model: anthropic.BetaManagedAgentsModelConfigParams{ID: "claude-opus-5-6"},
    MCPServers: []anthropic.BetaManagedAgentsURLMCPServerParams{{
        Name: "github",
        URL:  "https://api.githubcopilot.com/mcp/",
    }},
})
```

Agents are persistent, so this call belongs in setup and stays out of the request path.